A recipe and home-brewing app treats any finished Claude stream as a good answer. It leaves the text on screen and saves it to the chat. Occasionally that text is a stub that ends abruptly, because a safety classifier stopped the response for a possible policy violation. Claude Platform calls this a streaming refusal.

Handling it takes three steps. First, check the stop reason when the stream ends, which in the Messages API is `"refusal"` for this case. Second, replace the partial text with a message, because the API can't withdraw what the user has already seen. Third, remove the declined turn from the conversation history, because later requests to the same model keep getting refusals while it's there. Any other stop reason skips these steps.